**Q: We have several Claude workspaces in one Google Cloud project. Do I grant IAM access workspace by workspace for Claude Desktop users? And do service accounts need it too?**

You grant it on the project. To connect Claude Desktop on 3P (Claude Desktop set up for third-party inference) to Claude Models on Google Cloud (Anthropic managed), each identity that connects needs the `roles/claude.user` role on the Google Cloud project. That includes people and service accounts alike.

The role applies to every workspace in the project. One grant therefore covers all of them, and it isn't limited to the workspace whose ID you configure in Claude Desktop. Don't confuse it with `roles/claude.admin`, which is an example of a role that lets someone open the Claude Console to find a workspace ID.